**Am I right that Apollo or Clay data only supports an outreach-composer email and isn't enough of a reason to write by itself?**

That's correct. The outreach-composer skill in Anthropic's Small Business plugin grounds each message in a hook, a specific reason for contacting that prospect. When Apollo or Clay is connected, either can fill in contact and company detail such as role, tenure, company size and tech stack. Those specifics can make a thin hook usable and keep a message from reading as generic. The skill is explicit about the limit, though: this is enrichment data, and it is not a hook on its own.